**Q: Our batch workers run in a Kubernetes cluster and need to talk to Claude. What has to be true of our setup before we can use short-lived tokens?**

Something has to vouch for the workers. Workload Identity Federation (WIF) is the Claude API method that gives short-lived tokens to code in a cluster, on a server, or in CI, and its prerequisite is an identity provider. That term means a service that hands your workload a signed token stating what the workload is. Many platforms call these OIDC tokens.

Kubernetes issues such tokens, as do AWS, Google Cloud, and GitHub Actions. With WIF, your workers act as a service account, a named non-person identity in your Claude Console organization, scoped to one workspace.